**What causes a schema request to switch from Claude Opus 5.5 to a newer model?**

*Structured outputs behave differently after 5.5, and I want to know exactly when my traffic would cross that line.*

It crosses only when you name the later model yourself. A Claude API request that carries a structured outputs schema moves from a Claude 5.5-or-earlier model to a later one in two cases: the later model is the value of `model`, or it appears in a `fallbacks` entry, which is the setting for server-side fallback. If neither place names a later model, the request doesn't move to one. "Claude 5.5 or earlier" here means Claude Mythos Preview plus every model numbered 5.5 or lower, including Claude Opus 5.5.